Gwen is a researcher who starts long data-cleaning jobs in Claude Code and then walks to the lab. One afternoon she returned to find the session stopped at a question Claude had asked her. She remembered such questions moving on by themselves when she was away.

Her memory matches the earlier behavior. The dialog that Claude Code shows for these questions comes from `AskUserQuestion`, and Claude Code 2.1.200 changed it so that it no longer auto-continues by default. From that version on, the dialog does not move on without her unless she asks for that.

The way to ask is an idle timeout, which is opt-in. Gwen can type this inside a session and turn the timeout on there:

```
/config
```

A colleague who prefers that questions wait for an answer does not need to change any setting.